A sales or business development team sends over a fresh NDA, and someone in the legal team has to work out whether it can be signed under standard delegation. They may also want to check it for non-solicitation or non-compete terms embedded in the text, or for carveouts (standard exclusions from confidentiality) that have been left out. Those are the occasions that Anthropic's Legal plugin, published in the GitHub repository anthropics/knowledge-work-plugins, lists for its triage-nda skill.